**Getting a result after the connection drops**

An MCP (Model Context Protocol) workload whose result has to survive a lost connection cannot count on reconnecting to its SSE response stream under SEP-2575 ("Make MCP Stateless", Final, created 2025-06-18). A drop implicitly cancels the request, and resumable streams no longer exist. The required route for durability or resumability is the tasks primitive, which gives a client explicit ways to fetch results after the disconnect. Where the protocol has changed since the SEP was finalized, the current specification applies.